`service_account_id` in the Claude API's legacy Messages usage report (`GET /v1/organizations/usage_report/messages`) identifies the service account that made the request. It is `null` if no service account made the request or if the report is not grouped by service account. The value can be the ID of an Anthropic-managed service account, such as one that runs Claude Managed Agents sessions, and the Service Accounts endpoints do not return those accounts.